**Skills in a repo are just Markdown docs, so they're harmless, right? I figured Claude Managed Agents vets them before loading anyway.**

Both assumptions are wrong. Skills under `.claude/skills/` in a repository mounted through the `github_repository` resource are agent instructions, and Managed Agents loads them at session start with no review step. Treat them as part of your trust boundary, meaning the set of inputs that can direct what your agent does.

Anyone able to commit to the mounted repository can add a skill or edit an existing one. That includes a contributor, an external pull request that gets merged, or a compromised dependency. Whatever discoverable skill content is in the checked-out state when the session starts becomes available to the agent.